**Default Bedrock or Vertex endpoint until the user consents in Claude Desktop**

From v1.30096.1 (2026-08-13), Claude Desktop stayed on the provider's default endpoint for Bedrock or Vertex until the user approved the endpoint that a bootstrap server delivered. Approval was requested one time, then again if the endpoint changed. Only people who had typed the bootstrap server URL into Settings or a local config file encountered it; nothing changed where device management set that URL or where `trustBootstrapDelivery: true` was configured. This was the same `trustBootstrapDelivery` prompt that `inferenceGatewayBaseUrl` already showed, extended to the keys `inferenceBedrockBaseUrl` and `inferenceVertexBaseUrl`.